Kenji is designing the interface of a travel planner. Users ask things like, "Plan a road trip out of San Francisco with two stops, weighing weather and drive time." He wants to show progress on screen, so he needs to know what comes back from the model and in what order.

His agent loop calls Claude Opus 5 with a `get_weather` tool and adaptive thinking, the mode in which Claude decides when and how much to reason. With `thinking={"type": "adaptive", "display": "summarized"}` in the Python SDK request, the output has three kinds of content. Thinking blocks come first, where Claude works through the trade-offs. Tool calls follow, checking the weather in each city. Finally, a text block gives the actual recommendation. The `"display": "summarized"` setting is what returns the reasoning text, so Kenji can present the reasoning, the lookups and the answer in sequence.